**Decision guide: wait, retry, replay or drop the thread**

A message thread (Claude Messages API, beta header `message-threads-2026-08-12`) begins with a create request holding the full conversation, followed by continue requests holding only new messages. A replay is a new create request with the full conversation. When a turn goes wrong, the situation determines the response.

**Wait** when a streamed response has delivered its `id` in `message_start` but `message_stop` has not arrived. Continuing in that window can return a 404.

**Resend unchanged** when the stream of a continue request breaks before `message_stop`. The SDK thread helper does not perform this retry.

**Fix and retry** when `thread_not_found` follows a `passthrough` user profile ID that was accidentally added, altered or omitted. The ID must match on all requests of the thread or be absent from all. Correcting it is better than replaying, which can lose earlier thinking blocks.

**Replay** in these cases:
- The resend after a dropped stream returns `thread_already_continued` or `thread_continue_in_flight`. The server may have saved the response or may still be producing it, and replaying your exact copy is safe.
- The continue request returned `thread_not_found` because the stored conversation can't accept the new content. Examples are a first image in an image-free conversation and, with async tools, a `tool_result` with `status: "running"` or a later result for that call. Put those results in the create request, which takes any result that an unthreaded request takes. A similar block on a later turn can fail again.

**Drop `thread`** when a continue request returns 404 straight after a replay and the API might be unable to store the conversation, such as a very large one. To have the SDK thread helper do this, create it with `unsupported_request_behavior` set to `continue_unthreaded` (`unsupportedRequestBehavior` in TypeScript). Without that setting, the helper replays on each turn.